Shortly before a trustees' meeting, a school foundation manager needs a quick look at how three fundraising outcomes compare. She worries that asking Claude about budget scenarios will get her something elaborate, the sort of thing an accountant would want to audit, when she only has minutes to absorb it.

She should tell Claude what the comparison is for. Adding the decision context to a scenario prompt in a Claude chat, with a phrase like "board call in an hour," signals that the goal is seeing the shape fast and not building a model to hand to finance. So along with her total, her rough percentage split and the outcomes she wants side by side, she includes a few words about the meeting and how soon it starts.